Arjun, a project coordinator, wants Claude Code to reject vaguely worded tasks as they are created, but he does not want the session to stall on each rejection. He assumes he must switch on an extra option to keep things moving.

For this event he does not. With a prompt hook (`type: "prompt"`) on `TaskCreated`, an `ok: false` response returns the reason to Claude as a tool error and the turn continues. `PostToolUseFailure` behaves the same way. On `TaskCompleted` during a `TaskUpdate` call, Claude receives the reason as the tool result and the turn also continues. All three cases ignore `continueOnBlock`, the optional field that on some other events keeps a turn going after a block.

```json
{
  "hooks": {
    "TaskCreated": [
      {
        "hooks": [
          {
            "type": "prompt",
            "prompt": "Block tasks with no clear outcome. $ARGUMENTS"
          }
        ]
      }
    ]
  }
}
```